**Removing a library marketplace plugin mid-outage**

*We want to retire a plugin from our library marketplace this afternoon, but our customer-managed encryption key is currently disabled. Deleting doesn't read any content, so I expect the Plugins API to allow it. We're a Claude Enterprise organization.*

Don't count on it. Before a plugin in the library marketplace is deleted, its skills must be withdrawn from claude.ai, and that withdrawal needs the key. While the key is unavailable, `DELETE /v1/organizations/plugins/{plugin_id}` can return `400 cmek_key_disabled`. The plugin is then not deleted and stays in place. A `503` is another possible response.

Retry the delete after the key is restored. In the meantime, installation settings, which control who can use an organization-owned plugin, work normally, so you can still change those.